`command`, `args` and `env` describe how Claude Desktop on 3P launches a local (`stdio`) MCP server listed in `managedMcpServers`. `command` is the absolute path to the server executable on the user's machine. `args` is a string array with one argument per entry. `env` is a name-to-value object of environment variables set for the command. `command` is required unless `platformOverrides` gives a `command` for at least one operating system.

```json
{
  "name": "example-local",
  "transport": "stdio",
  "command": "/usr/local/bin/example-mcp",
  "args": ["--mode", "read"],
  "env": { "LOG_LEVEL": "info" }
}
```